**Decision guide: Messages API or Managed Agents for work that needs thinking**

Thinking, the step in which Claude reasons before responding, exists on all Claude models, so wanting it rules out no model. The choice turns on platform and on control.

**Which platform hosts the application?** Teams on Amazon Bedrock, Amazon Bedrock (bedrock-runtime), Microsoft Foundry, or Claude Models on Google Cloud (Google managed) get thinking through the Messages API, with every model covered. Teams on Claude Platform on AWS, Claude Models on Google Cloud (Anthropic managed), or the Claude API can pick either the Messages API or Managed Agents, again with every model covered.

**Does the application need to configure thinking itself?** If so, use the Messages API, where each request can carry a `thinking` field. Managed Agents offers no such field in the agent definition. It keeps thinking on at all times and supplies the configuration on its own.

**Is the real goal lower cost or faster replies?** That goal calls for effort, the setting that governs how many tokens Claude spends on a response. With effort, a single model can give up some depth in exchange for speed and savings, or do the reverse. In Managed Agents, effort is set on the agent's model and is the way to tune thinking.

**Must users see the reasoning?** A Messages API request can set `display` to `"summarized"` inside `thinking` to receive a readable summary. A Managed Agents session reports thinking with an `agent.thinking` event, and that event has no text.